Time taken and number of manual steps are the two measures applied to routine requests in Model Context Protocol (MCP) project administration. Each is measured before a task is automated and after, and success means that both go down. This before-and-after measurement is carried out by the MCP Infrastructure Working Group, whose charter lists faster requests with fewer manual steps as a success criterion.